**Which SDK release knows the newer Sonnet model**

A product manager at an online tutoring company asks Farid to try a newer Sonnet model in the homework helper. Farid's TypeScript service has not had its dependencies touched since summer, and he wants to know which library release added that model before he changes anything.

His service uses the Anthropic Foundry SDK for TypeScript. Version 0.5.0 of that SDK, released on 2026-09-28, added the model `claude-sonnet-5-5`. His installed version is 0.4.0, from 2026-06-18, which came out before the addition.

Farid upgrades to at least 0.5.0 and uses the exact model identifier:

```ts
const model = "claude-sonnet-5-5";
```

If he goes further than 0.5.0, two later changes deserve attention: 0.6.0 (2026-10-14) added native OpenTelemetry tracing, and 1.0.0 (2026-10-21) carried a breaking change for API version `2026-10-21`.